A dynamic workflow in Claude Code is a script, written by Claude, that runs many subagents in the background and returns a single result. Subagents are workers that run in isolated context and report summaries. Dynamic workflows are intended for work that outgrows a handful of subagents and for findings you want cross-checked. One example is an audit of a whole codebase in which a second set of agents verifies each finding.